`access_transparency_required` is an error code of the Claude API's Create Workspace endpoint (`POST /v1/organizations/workspaces`), sent with HTTP status 400. It means that the request needs Access Transparency, that Access Transparency is off, and that the request cannot turn it on. The code appears in `error.details.error_code` of the response body, and the error's `message` tells the caller what to do next.